# How the Claude Code npm package delivers its binary

Installing Claude Code from npm happens in two stages. In the first, the `@anthropic-ai/claude-code` package pulls in the native binary as an optional dependency chosen for the platform, for example `@anthropic-ai/claude-code-darwin-arm64`. In the second, the package's postinstall step, an install script run by the package manager, swaps that binary in for the `claude` command. Until the swap, `claude` is only a placeholder script, and skipping either stage leaves the placeholder where it is.

The first stage can succeed only where a prebuilt binary exists. Eight are published: `darwin-arm64` and `darwin-x64`; `linux-x64`, `linux-arm64`, `linux-x64-musl` and `linux-arm64-musl`; and `win32-x64` and `win32-arm64`. No Claude Code binary ships for any other platform.

The second stage depends on install scripts being allowed to run. Starting with npm 12, npm skips them by default. An install or update of Claude Code under npm 12 therefore completes while the postinstall step never runs. For a global install, the remedy is to close Claude Code and reinstall the latest version with the script allowed:

```bash
npm i -g @anthropic-ai/claude-code --allow-scripts=@anthropic-ai/claude-code
```

Anyone whose organization restricts install scripts should ask before running that command.

A leftover placeholder looks different on each operating system. On macOS and Linux, running `claude` produces a message that opens with this line:

```text
Error: claude native binary not installed.
```

Windows shows no such message. There, `bin/claude.exe` is the same shell-script placeholder rather than a real executable, so PowerShell and CMD report that they can't run the file. A Windows shell that refuses to run `claude` after an npm install therefore points to the same causes as the printed error on macOS and Linux.